The team behind a circuit-design copilot keeps running into limits: its long-standing no-retention arrangement with Anthropic doesn't reach every model or capability it would like to try. The lead wants stronger models without giving up zero retention.

That arrangement is Legacy Zero Data Retention (Legacy ZDR). It retains no Sealed Safety Data and has no automated safety monitoring, but it gives only limited model and capability access.

Enterprise Frontier Safeguards (EFS), in beta, is also ZDR, and it gives eligible organizations Claude's most capable models, such as Claude Fable 5.2. Two things differ from Legacy ZDR. Anthropic runs automated safety monitoring, and the team reviews the cases it flags. Sealed Safety Data (encrypted prompts, responses, and model reasoning) is stored in a bucket in the company's cloud account.